When AI-generated answers about a business have been observed and may contain statements that are materially out of date, a skill in the Claude marketplace is meant to find those statements. It works from actual example answers that carry dates, the current primary facts and proof of change. The listing for the SEO Toolkit & AI Visibility - Automations.app plugin gives this skill the name ai-answer-fact-drift-review.